# Decision guide: worktrees and Claude Code background sessions

A Claude Code background session can isolate its edits in a git worktree. Agent view (`claude agents`, research preview) is where you dispatch, restart and delete such sessions. The guidance below names the release that introduced each behavior.

**You want to see existing worktrees while dispatching.** Type `@` in the dispatch input. Version 2.1.203 extended that list to include the launch repository's registered git worktrees, limited to those inside its directory tree. The same release left your typed text in the input when a command isn't available in agent view.

**You need to restart a session that moved into a worktree.** Use v2.1.207 or later. That release made such a session keep its conversation when its process is restarted from agent view.

**You want to delete a session.** Version 2.1.208 set these outcomes:

| Worktree condition | Result of deleting |
|---|---|
| Session moved it onto a different branch | Worktree is still removed |
| It has commits that aren't pushed anywhere | Worktree and session row are both kept |
| Another session claims it | Worktree and session row are both kept |

The two keeping rules replaced behavior that destroyed the commits or orphaned the worktree. If a row stays after you delete it, look for unpushed commits or a second session using the worktree.

**You work outside a git repository with a `WorktreeCreate` hook.** A failure of that hook used to block the session from editing files. Version 2.1.203 removed the block for hooks that fail outside a git repository.